Business development reps, or BDRs, sit at the beginning of the sales process, according to John Albert, a BDR at Anthropic. In his August 7, 2026 article on how his team uses Claude, he gives the role two jobs: qualifying inbound demand and building outbound pipeline for the business. He writes that at Anthropic "those motions now run through Claude first."